`@zoom/appssdk` v0.16.26 is the starting point of the version range that the Zoom plugin's SDK version migration guide recommends for Zoom Apps. The guide belongs to the zoom-apps-sdk skill of the partner-built Zoom plugin for Claude, kept in the GitHub repository anthropics/knowledge-work-plugins. It lists "v0.16.26+" as the latest stable release and shows the dependency declared in package.json this way:

```json
{
  "dependencies": {
    "@zoom/appssdk": "^0.16.26"
  }
}
```